**The Claude Cookbook near-tie demonstration**

The near-tie demonstration in the Claude Cookbook zoom-tool recipe (November 22, 2025) is tuned for claude-fable-5. It asks whether Widget-A or Widget-E is higher at month 48 of a six-series line chart, where the lines lie about 8 pixels apart near a real crossing. Without a tool, Claude confidently chose the wrong line in 36 of 40 recorded runs. Given a zoom tool that returns magnified crops, it zoomed repeatedly, tightening each crop, and answered correctly in 40 of 40.